The `server_tool_use` block at the end of a paused Claude API response is what triggers resumption. When a response has `stop_reason: "pause_turn"` (the server-side tool loop hit its iteration limit) and is sent back as an assistant message, the API detects that trailing block and continues automatically. Do not follow the paused response with an additional user message such as "Continue."